Yuki, a platform engineer, runs Claude's Slack sessions on her company's own machines. After old sessions were deleted, she finds transcripts and uploads still on disk.

That's expected for Claude Tag sessions in a self-hosted environment. The Enterprise setting **Retention period for Claude Tag sessions** deletes the copy Anthropic stores. It doesn't delete what a session left on your runners, such as its local transcript, a copy of Claude's memory, uploaded files, and repository clones. The actions that delete Claude-side data leave these files too.

Yuki needs to delete them herself, or start a runner with `--remove-session-state` to have it delete most of them when a session ends; that flag leaves the memory copy and the repository clones the runner reuses. To keep a later session from reading leftover files, she gives each session its own fresh container.